**`ant beta:models` (Claude CLI)**

`ant beta:models` is the command group in Anthropic's `ant` CLI for Models requests that carry beta headers. In version 2.0.0, the first CLI release to use Claude API version `2026-10-21`, the `--beta` flag is gone from the plain `ant models` commands. Scripts that passed the flag there should change the command name and keep the flag.

```bash
# Before
ant models list --beta "$BETA"

# After
ant beta:models list --beta "$BETA"
```